A property manager scans a new tenant's paperwork as one long file. It contains a lease, a move-in checklist and several other papers, and afterward she still has a blank PDF form to complete. She wants the pile sorted and the form filled in.

The Extend plugin in the Claude marketplace lists three abilities that cover this. According to its listing, Extend can identify document types, break bundles into separate documents and fill PDF forms. Identifying types tells her which part is which. Breaking up the bundle turns the single scan into individual documents. Form filling handles the blank PDF. The listing presents these as things a user can do from chat, under the tagline "Turn documents into structured data."